# ERP Pre-Sync and ERP Post-Sync Compared

TRES Finance has two reports in its ERP Reports category, one for each side of a sync to an ERP (enterprise resource planning) system. The report catalog of tres-report-advisor, a skill in the TRES Finance plugin for Claude Code, describes both. ERP Pre-Sync is the preview before the sync, and ERP Post-Sync shows what TRES actually sent.

| | ERP Pre-Sync | ERP Post-Sync |
|---|---|---|
| API type | `PRE_SYNC_JOURNAL` | `POST_SYNC_JOURNAL` |
| Tabs | 2: Chart of Accounts Summary, raw_data | 1: raw_data |
| raw_data columns | 58 | 8 |
| Key columns | TX Hash, Date, Classification, Debit Account, Credit Account, Debit Amount, Credit Amount, Configuration Status, Missing Account Flag, Fiat Value, ERP Document Type | TX Hash, Date, Debit/Credit Account, Amount, Sync Status, ERP Document Number, Error Message |

The uses follow the timing. With ERP Pre-Sync, an accountant finds misconfigured transactions, locates transactions that have no chart-of-accounts (COA) rules, verifies debits and credits, and tests rules before a sync. The catalog's note on it is firm: "Always review this before syncing to catch missing accounts and wrong mappings."

ERP Post-Sync looks back at the result. It supports sync reconciliation, in which its rows are compared against the ERP, and it provides an ERP audit trail. Failed syncs are investigated by filtering on status = "failed".

Both reports list TX Hash and Date among their key columns. The Pre-Sync list includes ERP Document Type, while the Post-Sync list includes ERP Document Number.